**Fewer iterations and cached installs for Claude in GitLab pipelines**

Clear issue and merge request descriptions cut down the iterations Claude needs in a GitLab pipeline. Where the runners allow it, npm and package installs should be cached. The project rules file that Claude reads from the repository root, `CLAUDE.md`, should stay short and on topic. These three habits are the performance recommendations for the beta Claude Code GitLab CI/CD integration.